**I'm new to this and a little nervous. With Claude Cowork, do I have to spell out every click, and will it just grab control of my screen?**

Neither. Claude Cowork is built around telling Claude what you need rather than how to do it, so you describe the outcome and leave the method to Claude. For web tasks it opens browsers, and Anthropic says it takes over your screen only when it has to. The work also stays visible. Claude shows each step as it goes, including which files it opens, which tools it uses and which choices it makes. You can follow that progress from anywhere and redirect Claude if it heads in a direction you don't want.